# How to handle a spend limit increase request with the Anthropic TypeScript SDK

These steps use the organization methods of the Anthropic TypeScript SDK to review a request for a higher spend limit and answer it. In the code, `client` is an SDK client, `requestID` is the ID of one increase request, and each `...Params` variable holds the parameters for its call.

**1. List the requests.** This call sends GET /v1/organizations/spend_limit_increase_requests and returns `SpendLimitIncreaseRequestsPageCursor`.

```ts
const requests = await client.organization.spendLimits.increaseRequests.list({ ...listParams });
```

**2. Open one request.** `retrieve` takes only the ID, sends GET /v1/organizations/spend_limit_increase_requests/{spend_limit_increase_request_id} and returns a `SpendLimitIncreaseRequest`.

```ts
const request = await client.organization.spendLimits.increaseRequests.retrieve(requestID);
```

**3. Check the limits in effect.** Effective spend limits come from GET /v1/organizations/spend_limits/effective, as a `SpendSummariesPageCursor`.

```ts
const effective = await client.organization.spendLimits.effective.list({ ...effectiveParams });
```

Rate limits are a separate resource from spend limits. If the review also needs the organization's rate limits, call `client.organization.rateLimits.list({ ...params })`, which sends GET /v1/organizations/rate_limits and returns `OrganizationRateLimitsPageCursor`. That resource has no method other than `list`.

**4. Approve or deny.** Each decision is a POST to the request's path with /approve or /deny appended. Make one of these two calls:

```ts
await client.organization.spendLimits.increaseRequests.approve(requestID, { ...approveParams });
await client.organization.spendLimits.increaseRequests.deny(requestID, { ...denyParams });
```

The two results have different types. An approval comes back as `IncreaseRequestApproveResponse`, and a denial comes back as `SpendLimitIncreaseRequest`, the same type that `retrieve` returns.